Waiting at an airport gate, a sales analyst named Wei clicks a teammate's link to a Claude artifact with the quarterly figures. An access-denied message appears where the content should be, although the same link opened fine at her desk yesterday.

Her company is on a Claude Enterprise plan with IP allowlisting turned on. That feature, offered on Enterprise plans only, limits Claude access to IP addresses the organization has approved. When someone in the organization opens an artifact from an IP address that isn't on the allowlist, they see an access-denied message instead of the content. The airport network isn't on the list, which explains the change. Wei can open the artifact from an allowlisted address, for example through the company VPN if its exit point is listed. Someone blocked in error should contact their IT administrator.